**Textbook passage: the onboarding guide as a model for Agent Skills**

A new hire may arrive with broad ability and still know nothing of how one organization works. Teams close that gap with an onboarding guide. Agent Skills are organized along the same lines: each Skill is a directory that contains instructions, executable code and reference materials. This form is possible because Claude operates in a virtual machine with filesystem access, and that environment lets Skills deliver capabilities that prompts alone cannot.

The purpose matches the analogy. A Skill is a reusable, filesystem-based resource that carries domain-specific expertise, namely workflows, context and best practices, and so makes a specialist out of a general-purpose agent. Skills are also modular. Each one extends Claude's functionality with its own package of instructions, metadata and optional resources, such as scripts or templates.

An organization captures its own knowledge in custom Skills, which package domain expertise and organizational knowledge. Three routes exist for supplying one: creating it in Claude Code, uploading it through the Skills API, or adding it in claude.ai settings. A support team, for instance, might package its escalation workflow together with its reply templates.

Authorship does not change how a Skill operates. Anthropic's pre-built Agent Skills and a developer's custom Skills work the same way. On supported models such as claude-mythos-5-2 and claude-opus-4-8, once a Skill is available in the environment, Claude uses it automatically when it is relevant to the request.